**Seven platforms, one status**

Whether requests go to Claude Models on Google Cloud (Google managed or Anthropic managed), Microsoft Foundry, Amazon Bedrock, Amazon Bedrock (bedrock-runtime), Claude Platform on AWS or the Claude API, Claude's ability to reason before it answers carries the same status: stable. On data handling, the capability is eligible for zero data retention, abbreviated ZDR, although restrictions apply to Covered Models. The feature that has this status and this eligibility is thinking.